Developers looking for more savings than the batch discount alone provides can add a second one. When many asynchronous Claude requests share the same content, such as a long document, that content can be cached, potentially reducing processing time as well as spending. The two pricing discounts can be applied together. The combination is prompt caching used inside the Message Batches API.